`remote-api-auth` is a skill in the Remote.com plugin for Claude. It covers authenticating to the Remote.com REST API and obtaining access tokens for an integration. Its description says to use it when setting up API access and when choosing between the two kinds of authentication: customer auth, which relies on an API token, and partner auth, which relies on OAuth.